**Starting a Claude Desktop third-party configuration from an example**

An administrator who deploys Claude Desktop on third-party (3P) does not have to choose every configuration key from nothing. Ready examples exist at three levels of restriction, and the work is to take one, adjust it for the organization's environment, and add the inference-provider keys that the organization's cloud needs. These example key sets are called security profiles, and their names are Standard, Restricted and Locked down. They are samples to adapt, not presets built into the app.